A member of a Claude Team or Enterprise organization gets some organization plugins without doing anything, namely those marked "Required" or "Installed by default." Others, marked "Available to install," are optional and have to be added by the member, who finds them under Customize > Plugins on the Discover tab. So that shared tooling doesn't pick up conflicting changes, plugins managed by the organization are not editable by members.